**What an agent must be able to do to take on-call duty**

Remembering past work, investigating and acting on a problem, knowing when to resume, and knowing what the job is: these are the abilities an AI agent needs for on-call duty. They correspond in order to memory, connections and access, schedules, and instructions. The four-part list belongs to Sachin Malhotra of Anthropic's Continuous Integration team, who set it out on August 18, 2026 when describing an on-call agent built on Claude Tag.